An executive assistant has started writing long instructions for Claude: open the calendar, click the create button, find the guest field, type each name. The instructions take longer to write than the task takes to do.

For Google Calendar, that detail is unnecessary. Claude in Chrome, the browser extension available on Pro, Max, Ultra, Team, and Enterprise plans, has built-in knowledge of how to navigate popular platforms, including Slack, Google Calendar, Gmail, Google Docs, and GitHub. Simple commands such as "schedule a meeting" or "update the doc" work without step-by-step directions. The assistant can open the side panel beside the calendar, say what meeting she wants and with whom, and leave out the clicks. Anthropic is continuing to expand Claude's site-specific capabilities.